# Comparison: four ways Workload Identity Federation compares strings

Workload Identity Federation (WIF) compares configured strings with the claims of an incoming JWT before Anthropic issues an access token. The comparisons differ in small ways.

| Configured value | JWT claim | How the comparison works |
| --- | --- | --- |
| `subject_prefix` | `sub` | The match is exact, or by prefix when the value ends in `*`. It is case-sensitive either way. |
| `audience` | `aud` | The claim must contain the exact string. In an array, one exactly matching element is enough. |
| `claims` | Any top-level claim | Each named claim must equal its required string. |
| `issuer_url` | `iss` | The claim must equal the registered URL exactly. |

The name `subject_prefix` can mislead. The value `system:builder` matches only that subject, while `system:builder*` also matches `system:builder-2`. Neither matches `System:builder`.

The `audience` matcher cannot be the sole content of a rule's `match` block. At least one of `subject_prefix`, `claims` or `condition` has to be set, which guards against a rule that would take every token an issuer signs.

The `claims` matcher reaches only top-level string values. Nested, numeric, boolean, list and map claims call for a Common Expression Language (CEL) `condition`. Reach for the static matchers first when they say what you mean, because a CEL condition is a security boundary and an overly permissive one widens access.

The `issuer_url` is sometimes nothing more than a comparison string. In the `inline` and `explicit_url` JSON Web Key Set (JWKS) modes, and in `discovery` mode when `jwks.discovery_base` is set, Anthropic does not fetch it. The URL may then contain an internal hostname or a non-standard port.